**Q: Mac admin here. Which preference domain does Claude Desktop read, and should the Claude for Government profile target the user or the device?**

Claude Desktop reads managed preferences in the `com.anthropic.claudefordesktop` domain. Have your management system install the profile for the whole computer, as a machine profile, not for one user account, and keep every key in that one profile. All values are strings, including `true`:

```xml
<key>bootstrapUrl</key>
<!-- substitute the Claude for Government host -->
<string>https://<claude-for-government-host>/gateway-api/user/bootstrap</string>
<key>disableDeploymentModeChooser</key>
<string>true</string>
<key>deploymentMode</key>
<string>3p</string>
```

These keys point the app at Claude for Government, hide the claude.ai sign-in option, and keep the app on Claude for Government. The `deploymentMode` key is required on Claude Desktop 4.16336.0 or later, and earlier versions read `disableDeploymentModeChooser`, so set both.